Marta leads quality assurance for a logistics app, and she is tired of test snippets that check only the success case and cannot be dropped into the repository. She wants to know what to demand from a test-writing agent. The sample `test-generator` agent in the AI-Assisted Agent Generation Template of the plugin-dev plugin (anthropics/claude-plugins-official) gives her wording to borrow. Its responsibilities tell the agent to generate test cases covering happy paths and edge cases, follow project testing conventions, and ensure high code coverage. Its output format asks for whole files instead of fragments:

```
**Output Format:**
Generate complete test files with:
- Test suite structure
- Setup/teardown if needed
- Descriptive test names
- Comprehensive assertions
```

Setup and teardown are the only conditional item, included when needed. Marta puts the same requirements into the system prompt of her team's agent file.